A telemetry destination's workspace list in the beta Claude API can change without its last-modified time moving. This happens when a single workspace is added or taken off the list, so a tool that watches only that time would miss the edit. If the list is instead changed through an update to the destination, the time does advance. The time in question is the `updated_at` field of `BetaTelemetryDestination`.